A project coordinator at a construction firm keeps the schedule for a renovation in a shared online sheet. Before the weekly meeting she wants to know how the timeline looks and would like a chart that sums up the sheet, without building it by hand. The Smartsheet connector, listed in the Claude marketplace on claude.com, is meant for this kind of request. It lets people analyze and manage Smartsheet data with Claude through conversation. Its listing gives two examples of what to ask for: analyzing project timelines, and creating graphs that summarize the information in a sheet. She adds the connector from the listing's "Add to Claude" link, then asks Claude in plain words to analyze her renovation timeline and graph a summary of the sheet.